**Pencil-and-paper exercise: which thinking blocks must go?**

*Setup.* A research assistant built on the Claude API stores this history and sends it with a new turn:

| Position | Role | Content blocks, in order |
|---|---|---|
| `messages.0` | user | text |
| `messages.1` | assistant | `thinking`, text |
| `messages.2` | user | text |
| `messages.3` | assistant | `thinking`, text, `thinking` |
| `messages.4` | user | text |
| `messages.5` | assistant | `redacted_thinking`, text |
| `messages.6` | user | text |

The response is a 400 `invalid_request_error`:

```text
messages.3.content.0: Invalid `signature` in `thinking` block. The block is bound to a different conversation. Remove the block, or set `thinking.block_binding.prefix_mismatch_behavior` to "drop_block".
```

*Step 1: read the position.* `messages.3.content.0` is the first block to fail the prefix check.

*Step 2: find the cause.* Set the current `system`, `tools`, and `messages.0` through `messages.2` beside what was sent when the model generated that block. Suppose the comparison reveals that a cleanup job rewrote `messages.2`.

*Step 3: rule out the easy answers.* Sending the history again fails identically. Disabling the cleanup job leaves this conversation broken, because the rewritten text is still stored in it.

*Step 4: strip.* The manual fix removes the named block plus each `thinking` or `redacted_thinking` block that follows, whether in the same message or a later one. Three blocks qualify: `messages.3.content.0`, `messages.3.content.2` and `messages.5.content.0`. The block in `messages.1` precedes the failure and is outside the rule.

*Step 5: continue.* Retry, and keep those three blocks out of all future requests. The alternative route is `"drop_block"` with the `thinking-binding-controls-2026-08-01` beta header. For conversations not yet started, an append-only history (one that gains messages but never has earlier ones altered) prevents the error.